A supervising attorney at an immigration clinic is puzzled: the clinic's Clio connector is listed in its configuration, yet setup shows a hollow circle beside it rather than a check mark. That follows a rule in the cold-start-interview skill of the legal-clinic plugin, from Anthropic's claude-for-legal repository. When probing integrations, the skill tells Claude to report ✓ only if an MCP tool call actually succeeded. A connector that is configured but untested is marked ⚪, along with a one-line how-to for confirming it.

The skill forbids reporting ✓ from `.mcp.json` declarations alone, because that "misleads users into thinking something is wired up when it isn't." The attorney can follow the one-line how-to, and `/legal-clinic:cold-start-interview --check-integrations` re-runs just this check.